**Coding in the terminal as a Pro, Max or Ultra subscriber**

Someone who already has a Claude Pro, Max, or Ultra plan and wants help with code in the terminal can put that plan to use there. All three plans are supported by Anthropic's terminal coding product, Claude Code. An Ultra subscriber who wonders whether their plan qualifies gets the same answer as a Pro or Max subscriber: yes, Claude Code can be used with it.